A newly qualified primary teacher in Leeds already uses Claude to think through her week. She is tired of pasting lesson material into each chat and wants Claude to reach teaching resources built for the curriculum she has to teach in England.

The Oak National Academy connector, listed in the Claude marketplace, fits this need. It brings Oak National Academy's free, fully sequenced resources for England's national curriculum into conversations with Claude. The listing describes them as "Free, national curriculum-aligned Oak teaching resources."

To set it up, she opens the Oak National Academy listing on claude.com and selects "Add to Claude." The listing cautions that Claude can draw on Oak's content once connected but will not always do so, and that Claude's outputs are AI-generated and not endorsed by Oak.